Code that edits earlier conversation turns can run without errors today and still fail on Claude Opus 5.6. Claude Sonnet 5 and Claude Opus 4.1, 4.5, 4.6, 4.7, 4.8 and 5 never test returned thinking blocks against the content before them. Claude Opus 5.5 and Claude Sonnet 5.5 might let such a request through. Claude Sonnet 5.6 already applies the Claude Opus 5.6 rule, and a conversation moving between those models needs its history left intact. The test behind these differences, which compares `system`, `tools`, and prior messages, is the prefix check.